**When a hook finds its settings file missing or broken**

A plugin hook should not crash because its `.claude/plugin-name.local.md` file is absent or damaged. For an absent file, exiting with status 0 is enough, since the plugin simply has no configuration. For a file whose critical field comes back empty, the hook warns on stderr, deletes the file and still exits 0:

```bash
if [[ -z "$CRITICAL_FIELD" ]]; then
  echo "Settings file corrupt" >&2
  rm "$FILE"  # Clean up
  exit 0
fi
```

This graceful failure is the error handling practice that the plugin-dev plugin-settings reference recommends for Claude Code plugins.